# How to give Claude Code sessions S3 access through the self-hosted Agent Proxy

The self-hosted Agent Proxy can sign sessions' requests as its own AWS identity through a secrets file entry with `identity: aws_credentials`. These steps keep that access narrow for Amazon S3.

1. **Name each bucket's host.** Put every bucket's own S3 host in the entry's `allowed_hosts`, which must be exact hosts. Restart the proxy after changing the entry.
2. **Scope the grants.** Give the identity S3 access per bucket and prefix, and leave S3 Block Public Access turned on.
3. **Withhold sharing rights.** The identity shouldn't be able to set object ACLs or resource policies, share resources, or export data. It also shouldn't change or bypass the retention and legal hold settings of S3 Object Lock.
4. **Remove token-returning calls.** A read-only policy for S3, Amazon ECR, or AWS CodeArtifact can contain calls that return a token. Such a token keeps working outside the proxy for up to 12 hours, until it expires, so include those calls only when sessions need them.
5. **Account for copies and batch deletes.** The path limits of a Claude Tag bundle, where the credential is saved on claude.ai, don't examine the source object of a copy or the objects named in a batch delete.
6. **Turn on blocks.** Set the `SELF_HOSTED_AGENT_PROXY_BLOCK_DANGEROUS_CLOUD_CALLS` environment variable to `all` or to a list of types. The `storage` type refuses S3 copies and batch deletes. The `credentials` type covers S3 Access Grants, S3 Express, ECR, and CodeArtifact token calls.

Blocks are off until you set the variable and they are best effort, so the identity's permissions remain the limit to rely on.